An engineer at a print shop is building reusable layouts with an AI agent. She does not yet need a method's exact arguments. She wants an explanation of how templates and export work in the design engine, ideally with a recipe to follow.

The `guide` skill in the CoDesign plugin, available in the Claude marketplace, serves that purpose. According to the plugin's listing, it looks up CE.SDK Node.js reference docs, guides and configuration pages. These hold prose explanations, recipes and concept docs for everything the engine can do, and the topics named include text, fills, colors, export, video and templates. Her two subjects, templates and export, are both among them. When she later needs the exact signature, parameter types or return type of an `engine.*` method, CoDesign's `api` skill is the one that provides it.